Local examples taught engineers to use AI coding assistants more effectively than centralized training did. When a team found prompts that worked for its own codebase, it passed them around within the group, creating organic knowledge transfer. Central efforts ran too, in the form of all-hands presentations for engineering, dedicated training sessions and "hint buttons" in internal tools. This finding is reported in Anthropic's customer case study of Stripe's Claude Code deployment.